**Q: New to Claude Code mods. My pane has a text field. How do I get what the person typed, and can I see it before they hit Enter?**

The text field element is `Input`, and it has two callbacks. `onSubmit(value)` runs with the field's text when the user presses Enter. `onInput(value)` runs on every change, so it gives you the text as it's being typed. In JavaScript, inside the pane's `ui.render` hook, with `draft` and `notes` as variables in your module:

```javascript
const { Input } = $.ui.resolve(e)
return Input({
  key: 'new-note',
  label: 'Note',
  value: '',
  onInput: (value) => { draft = value },
  onSubmit: async (value) => { notes = [...notes, value.trim()] },
})
```

Every `Input` needs a `key`. Submitting one doesn't start a turn unless your callback calls `$.prompt.submit`.